**Upfront tool definitions and their limit**

Upfront tool loading is the practice of giving Claude every tool definition at the start. The Claude Cookbook recipe "Tool search with embeddings" lists its drawbacks: the definitions consume the context window, latency and costs increase, and Claude has a harder time finding the right tool. Applications with dozens of specialized tools already run into these problems, and the recipe, whose Python examples use `claude-sonnet-5-5`, calls the approach impractical beyond about 100 tools.